A solar-panel quoting product runs Claude through AWS, where each installer partner's credentials reach only that partner's uploaded quoting instructions. The team plans a second deployment on Google Cloud and expects to copy the layout into one project.

The layout won't carry over, because cloud IAM treats workspaces, the containers that hold custom Agent Skills, differently on the two platforms.

On Claude Platform on AWS, an IAM policy can name a particular workspace and grant or deny access to it, which is what the current setup relies on. On Claude Models on Google Cloud (Anthropic managed), an IAM role applies to every workspace in the Google Cloud project. Several workspaces inside one project therefore place no limit on who can read, use or manage their resources. The team should review the cloud access rules before relying on workspaces to separate partners.